An Analytics API key is an Enterprise Admin API key, created in claude.ai, that carries the `read:analytics` scope. It works with two APIs: the Claude Enterprise Analytics API and the Usage and Cost Analytics API. Admin API endpoints, such as those for members and invites, require an Enterprise Admin API key to have other scopes.